`sqlite_master` and `PRAGMA table_info` are the two SQLite features that the Claude Cookbook's Text to SQL guide (September 23, 2024) uses to read a schema before indexing it for Retrieval Augmented Generation (RAG). A query on `sqlite_master` yields the table names, and `PRAGMA table_info` then yields one row per column of a given table. In each such row, `col[1]` is the column name and `col[2]` is the column type. In Python:

```python
with sqlite3.connect(DATABASE_PATH) as conn:
    cursor = conn.cursor()
    cursor.execute("SELECT name FROM sqlite_master WHERE type='table';")
    for table in cursor.fetchall():
        for col in cursor.execute(f"PRAGMA table_info({table[0]})").fetchall():
            print(table[0], col[1], col[2])
```